Shop Pay in Claude Duet has a current limitation: some sites can block Claude Duet from paying. When a site does that, the user may need to finish the purchase themselves. Shop Pay is Shopify's wallet, which Claude Duet uses to pay for purchases the user approves, and Claude Duet is a research preview for Pro and Max plans in the US.